# Briefing: CLAUDE.md for Monorepos and Organizations

**Subject:** Anthropic's recommendations, dated June 18, 2026, for arranging the CLAUDE.md instruction files that Claude Code reads when many teams share code.

**The problem.** A single root CLAUDE.md reaches every engineer's session in full, relevant or not. Anthropic cautions that such a file tends to swell because teams add to it and nobody removes anything, and that the excess spends tokens while weakening adherence to the important instructions. Its remedy is to shift team-specific conventions to path-scoped rules (rules that load only for matching files) and procedures to skills.

**Root file.** Anthropic suggests fewer than 200 lines, a named owner, and code-style review of changes. The file works best as a codebase overview or an index to other files, written explicitly, with reasons for constraints and with examples.

**Team files.** Each team's directory in a monorepo should have its own CLAUDE.md so that teams load only their own conventions. A file below the folder where the session began loads on demand; `app/api/CLAUDE.md`, for instance, loads when Claude reads something under `app/api`. The context cost is low. One limitation applies: after Claude Code compacts the conversation, the file is lost until its subdirectory is touched again, as happens with path-scoped rules.

**Opting out.** Developers can use the `claudeMdExcludes` setting to skip files from teams whose code they never touch.

**Organization-wide standards.** Where a standard must cover every repository, such as security policies or compliance requirements, a centrally managed CLAUDE.md can be deployed to developer machines via MDM or config management. Individual settings cannot exclude it.